Ticket tiers and plan tiers are not variants in Claude Commerce Agents, Anthropic's anthropics/commerce-agents repository, when they differ in more than their option values, as ticket tiers with their own sections and fees or plan tiers with their own allowances do. Such siblings stay separate records grouped by an attribute, which is how the entertainment example handles them. Multi-seller offers are not variants either. Since a record carries one price, the backend returns the offer it would sell or lists each offer as a record of its own.